A billing export tells Dele, a site reliability engineer, that one service cost far more on the 14th than usual. It says nothing about what was going on that day. His workaround is to scroll through monitoring dashboards hour by hour, hoping something lines up with the date.

Claude Cowork can do that matching once Dele adds the Datadog connector, a link that lets Claude work directly with Datadog under permissions he controls. In the cloud cost anomaly workflow, which produces a report on where a cloud bill jumped and why, Datadog's role is correlation: Claude ties a cost spike to the traffic, deploy, or job that ran in the same time window.

With the connector added, a prompt instruction such as "trace each to the workload or change behind it" has operational data to draw on.